A YAML or JSON block is never the way to present a production day's record in Anthropic's Claude for Manufacturing plugin. Where the Operations page is shown, whether as the page itself or printed in full in a reply, the record takes the form of a field and value table following `shared/replies.md`, with plain entries such as `data_complete | false`. An ordinary reply reduces it to a single line giving the key, `data_complete`, the gap and stored or not. The morning-plant-pulse skill sets these rules for the records in `day_records.json`.